**Q: How do Enterprise and Advanced differ on automated response in Anthropic's Zero Trust tiers for agents?**

Anthropic's Zero Trust for AI agents guide adds automatic containment at the Enterprise tier. Automated responses are implemented for high-confidence threats: suspicious agent sessions are terminated, and credentials are revoked pending investigation.

The Advanced tier moves to orchestrated response playbooks with graduated escalation. It deploys SOAR capabilities for automated investigation and response, implements graduated responses based on threat severity, and coordinates containment across multiple systems. Both tiers build on Foundation, where alerts go to security teams with model-drafted triage context.